Why can a group outspend the limit on "its" workspace in Claude Models on Google Cloud (Anthropic managed)? Its members hold IAM roles on the Google Cloud project, and those roles allow them to use the project's other workspaces as well. The workspace limit therefore leaves part of their possible spending uncovered. To put a ceiling on the group itself, give it a Google Cloud project of its own and set the spend limit for that project's Anthropic organization.